An IT help desk lead, Rafael, keeps getting the same ticket: Claude Code installed without errors on a work computer, but a new terminal can't find `claude`. This is expected in several workplace setups, because the Claude Code installer leaves PATH, the list of directories a shell searches for programs, unchanged there.

Three setups tied to work machines have this effect. One is when the organization's managed settings apply on the computer. Another is a company Mac, identified by `/Library/Managed Preferences` holding a `.plist` file for an app that isn't Apple's. The third is a Windows work account, where the `USERDOMAIN` and `COMPUTERNAME` environment variables have different values.

Rafael tells affected staff to add the install directory to PATH themselves: `~/.local/bin` on macOS and Linux, or `%USERPROFILE%\.local\bin` on Windows. Other setups can cause the same behavior.